To get the most from cache, a commerce agent's request should place its least-changing content first. Most of the system prompt and the tool definitions go at the front, kept byte-identical across turns and sessions and closed with a cache breakpoint. Per-user context and conversation history come next, and whatever changes within a session goes at the end. The reason is that a cache read stops at the first byte differing from an earlier request. Anthropic's guide to the anatomy of effective commerce agents names these three segments global, session and volatile.